A wedding-venue group's developer maintains a coverage board showing which sales channels in Slack have the Claude Tag Bundle that the group uses for them. To save requests, the board refreshes a channel only when its last-changed timestamp is newer. After a manager detaches the Bundle from two channels, the board still shows both as covered.

The shortcut watches the wrong signal. In the Claude Tag API (beta, available to Claude Enterprise organizations only), a channel's `updated_at` field moves when a setting changes through the API, in claude.ai, or in Slack. Attaching a Bundle to a channel or detaching it doesn't move the field by itself.

The board should track attachments from the Bundle's side: check where the Bundle is attached on each refresh and build the coverage view from that answer. `updated_at` remains a reason to reread the channel's settings.